**Serializers that omit blank values**

A serializer configured to leave out blank data is hazardous for Claude API conversations that use preserved thinking. If it removes only the blank field and sends the remainder of the block, the request gets a 400. If it discards the entire block, the chain check on replayed reasoning can report `predecessor_missing` / `predecessor_reordered`. The object at risk in both cases is the empty `thinking` block, which has to be sent back intact.